**Q: If Claude's build-connector skill hooks my tool up through Zapier, something will be polling it all day and eating my tasks, won't it?**

Not in the default mode. The build-connector skill in Anthropic's small-business plugin defaults to what it calls on-demand actions: Zapier's MCP server exposes the tool's actions, and Claude calls them only when a skill runs. Nothing is scheduled, nothing polls, and no Zap (a standing Zapier automation) exists in your dashboard. Tasks, Zapier's billing unit, are used only on actual use. The skill says most scopes need only this mode, and gives two examples: a lead pull when the morning brief runs, and a record lookup when the owner asks for one.